**What `"display": "updates"` changes**

`"display": "updates"` is a beta thinking setting that puts text into blocks that would otherwise be empty. Claude Opus 5.6 returns any progress update longer than a sentence or two as a progress-update `thinking` block, and by default that block has no text. The setting is sent together with the `thinking-display-updates-2026-08-18` beta:

```text
thinking: {"type": "adaptive", "display": "updates"}
```

Each progress-update block then contains a summary of its update. The model's reasoning is still not shown.